**Q: If policy-diff flags the same shortfall two runs in a row, does the Regulatory Counsel plugin log it twice?**

It shouldn't. In Anthropic's claude-for-legal repository, the regulatory-legal plugin's gap-surfacer skill has an ingest mode, Mode 1, that handles gaps found by policy-diff, the skill that compares new regulations with your policy library. Mode 1 tells Claude to append those gaps to `gap-tracker.yaml` and to de-duplicate them along the way. The test for a duplicate has two parts: the same requirement and the same policy. When both match, the finding is one gap and isn't counted again. The skill states the rule as "same requirement + same policy = same gap, don't double-count."